# Troubleshooting streams in the Claude PHP SDK

These entries cover problems met when streaming Claude API responses from PHP with `anthropic-ai/sdk`.

**The call fails with `Unknown named parameter $model`.** The installed SDK is v0.4.0 or earlier, where arguments went into a single `$params` array. A call such as `createStream(model: 'claude-opus-5-6', ...)` uses named parameters, which work from v0.5.0 onward. Upgrade with this command:

```
composer require "anthropic-ai/sdk"
```

**A beta stream is being checked against the wrong classes.** Streams from `$client->beta->messages` use event and delta classes with a `Beta` prefix, found in `Anthropic\Beta\Messages`. If the `instanceof` checks import from `Anthropic\Messages`, switch the imports to the `Beta`-prefixed versions. The helper that rebuilds the final message, `MessageAccumulator`, has a matching choice: create it with `forBetaMessages()` for beta streams and with `forMessages()` for `$client->messages`.

**Partial tool input can't be read from the delta.** Tool input fragments arrive on an `InputJSONDelta`. The property is `$event->delta->partialJSON`, and the last four letters are all uppercase, so check the spelling.

**`parsedOutput()` returns `null`.** That is the expected result on a message produced by `MessageAccumulator`. Build the `StructuredOutputModel` yourself from the text block. For a model class named `Person`, with `$block` holding the message's text block:

```php
$person = Person::fromArray(json_decode($block->text, true));
```